**What does automating account research with Claude do for sales productivity at Tome's customers?**

Anthropic's case study says that by automating the research process, Tome enables sales reps to engage accounts faster. Sarin Devraj, a Tome executive, put it briefly: "Time savings is huge." On metrics, the case study describes an expectation. At the time it was written, Tome expected to improve key sales metrics such as emails sent, calls made and conversion rates. Tome's tool is an AI sales assistant in which Claude analyzes information about target accounts.